Finding no steps written for your deployment tool doesn't block a connect token switch on a Claude Enterprise MCP tunnel. The Helm instructions fill each such gap, and they cover two cases: creating a new Secret yourself, or restarting the pods after a secrets tool updates the existing Secret. This fallback applies to installs of the tunnel stack that are managed with Argo CD or with `kubectl apply`, Kustomize included.